**Q: Do I really have to hand-write all the mock data for my Freeform agent in the agent-sdk-workshop? I was about to start typing it out as CSV.**

Hold off on the CSV, and you don't have to start from nothing either. In the Freeform breakout of Anthropic's agent-sdk-workshop, each tool category (such as `knowledge` or `support`) expects its data as JSON files of a particular shape. The fastest path is to find a breakout that is close to your use case, `cp` its data directory, and edit the copy. The other breakouts come with mock data supplied, so they give you something to begin from. Writing your own data is still an option, provided the files follow the JSON shapes that your chosen tool categories expect.